After a tidy-up of labels in a community choir's rehearsal planner, the developer notices a mismatch. The hosted sheet-music tool server is now called `scores` in one part of the Claude request and still `music-lib` in another.

Those two strings have to agree. In the MCP connector, the beta feature that connects the Messages API to remote Model Context Protocol (MCP) servers, every server in `mcp_servers` has a required `name`. It is a unique identifier, and exactly one MCP toolset in the `tools` array must reference it through `mcp_server_name`.

A server defined with

```json
{
  "type": "url",
  "url": "https://example-server.modelcontextprotocol.io/sse",
  "name": "example-mcp"
}
```

pairs with

```json
{"type": "mcp_toolset", "mcp_server_name": "example-mcp"}
```

For the choir app, both fields become `scores`. Leaving the server with no toolset, or pointing two toolsets at it, would break the exactly-one rule.